**Where in the Python client does session creation for Managed Agents live, and what do the arguments mean?**

Look under `beta`. Claude Managed Agents is a beta feature, and the Python SDK method that starts a session is `client.beta.sessions.create`:

```python
session = client.beta.sessions.create(
    agent="agent_01J8XkN5uT3vHpLqRfWdY2",
    environment_id="env_01K2mPsT7hNwR4jXuLvCqD8",
    title="My first session",
)
```

Of the three arguments in this call, two come from the Claude Console. `agent` takes the ID of the agent you built there, and `environment_id` takes the environment ID that you copy along with it. The third, `title`, is the title you give the session, "My first session" in this example. The IDs shown are samples, so substitute your own. The feature's required beta header is `managed-agents-2026-04-01`.